**Code review: two tool-list variants for a Claude API cost experiment**

The change under review reproduces a step from the Claude Cookbook notebook "Cost Optimization on the Claude API" (August 9, 2026). Once the best model and effort setting is known, the notebook layers the other levers (prompt caching, input token management, agent-loop efficiency, output token management) onto it and reruns its ten-claim eval. These Python lines build the tool lists for two of those reruns.

```python
code_exec = {"type": "code_execution_20260120", "name": "code_execution"}
with_code_exec = TOOLS + [code_exec]

deferred = [tool_search] + [
    ({**t, "defer_loading": True} if t["name"] not in always_on else t) for t in TOOLS
]
```

**On `code_exec`.** The definition is right. The notebook declares the code execution tool with two fields, the type `code_execution_20260120` and the name `code_execution`, and appends it to `TOOLS`, the agent's existing tool definitions.

**On `deferred`.** This also matches. `tool_search` is the definition of the tool search tool, and it leads the list. Every tool whose name is missing from the `always_on` set is copied with `"defer_loading": True`, which defers its definition behind tool search. Tools in `always_on` pass through untouched.

**On the base configuration.** Both lists should run on the frontier setup, which is the notebook's Sonnet model at medium effort with caching on. Changing only `tools` is what makes the difference attributable to the lever.

**On expectations.** Please record cost and pass count for each run, because neither variant saved money in the notebook. Against a base of $500 and $494 per 10k tasks at 10/10, code execution kept 10/10 but cost $589 and $581. Deferral cost $543 and $537 and passed 8/10 and 9/10. Those figures describe this agent and this eval.